**Reporting the cursor position, and the envelope around it**

Asked where the cursor is, your application replies with short text in screenshot pixels. Asked for a capture, it replies with a list of content blocks containing the image. Only the payload changes between the two, while the wrapper keeps the call's ID and the toolset label:

```json
{
  "type": "tool_result",
  "tool_use_id": "toolu_01Ekh3vqB6yTs2mNc4Rw8pLd",
  "toolset_name": "computer",
  "content": "X=512, Y=384"
}
```

Failures keep that label too, so no member result goes out without `"toolset_name": "computer"`. This wrapper is the `tool_result` block for the computer use toolset (`computer_toolset_20260801`) on Claude Platform.